"What do I have to add to the request?" asks a developer whose podcast-editing assistant needs early discussion condensed while the latest exchanges keep their reasoning. The feature is compaction and preserved thinking on Claude Platform: the API summarizes older turns, and thinking blocks in the turns kept afterward can stay valid. It is in beta on select models, and Messages API requests need the `compact-2026-09-04` beta header.

In the Python SDK, the header goes in `betas`. Here `history` holds the conversation, and its first two messages are summarized by Claude Fable 5.1:

```python
summary = client.beta.messages.create(
    model="claude-fable-5-1",
    max_tokens=16000,
    betas=["compact-2026-09-04"],
    messages=history[:2],
    compaction={"type": "summarize"},
)
```

Any `system` and `tools` values must match those on the requests that produced the kept thinking. Setting `prefix_mismatch_behavior` takes a second header, `thinking-binding-controls-2026-08-01`, alongside the first.